Clicking **Resume** on an agent's page ends a pause applied by risk detection, the feature that reviews agents in self-hosted Claude Managed Agents. An administrator performs this action. It doesn't exempt the agent from later reviews, because the next check can pause the agent again. It also doesn't restore the sandboxes that the pause ended.